**Continuing after a tool-use or compaction limit (Bedrock Managed Agents, beta)**

To get an agent working again after a turn stops at a tool-use limit or a compaction limit in a Managed Agents session on Amazon Bedrock, send a `user.message`, which begins a fresh turn. The thread does not always go idle right away: sessions with `async_tools` enabled can keep it `running` first. Should the client still owe an answer to a tool call, the thread may idle under `requires_action` without terminating. Otherwise the thread becomes idle, a child thread goes on to terminate, and the reported stop reason is `retries_exhausted`.